A team that has compared its shopping or merchant agent with the anthropics/commerce-agents reference may want to adopt only some of the reference patterns. The comparison arrives as a conversion table, one line per area such as tools, UI or sessions, and the user chooses which lines to act on. Converting those chosen lines is the job of "Convert a row", the fourth step of the `/review-commerce-agent` command in the commerce-builder plugin for Claude Code.